Replit Agent is what powers Replit's MCP (Model Context Protocol) server, the integration offered as the Replit plugin in the Claude marketplace. The listing for the plugin says that the server transforms prompts into live, deployed apps. It describes those apps as complete with three things: databases, authentication, and custom domains. The stated result of a prompt is therefore a running application that has already been deployed.